The skill-creator viewer reads the field names of `benchmark.json`, the Benchmark mode output, exactly as the schema spells them. Writing `config` in place of `configuration` makes it show empty or zero values. So does placing `pass_rate` at the top level of a run when it should be nested under `result`. For this reason the schemas reference of skill-creator, in Anthropic's claude-plugins-official repository, says to always reference the schema when generating `benchmark.json` manually. The correct shape begins like this:

```json
"configuration": "with_skill",
"run_number": 1,
"result": {
  "pass_rate": 0.85,
```